Reading an organization's Compliance Roles through the Claude Compliance API can be done as a list or one role at a time. For the list, a client requests the organization's `roles` path:

```
GET /v1/compliance/organizations/{org_uuid}/roles
```

For one role, the client appends that role's `{role_id}`:

```
GET /v1/compliance/organizations/{org_uuid}/roles/{role_id}
```

These operations are named List Compliance Roles and Get Compliance Role, respectively.